Five capability groups cover what an AI agent needs to work with a phone line: managing phone numbers, messaging, placing calls, creating agents, and handling contacts and usage. All five are made available over MCP, the Model Context Protocol that lets Claude use outside tools. They are the key capabilities listed for AgentPhone in the Claude marketplace.